Priya, a backend developer on a Max subscription, used Opus 4.6 in Claude Code every day in March 2026. Most of her requests were routine, but now and then she hit a tangled concurrency bug and wanted Claude to work harder on that one reply without changing her setup for the rest of the day.

Claude Code 2.1.68 (March 4, 2026) covered both kinds of request. It made medium the default effort level for Opus 4.6 on Max and Team subscriptions, a setting Anthropic described as the sweet spot between speed and thoroughness that works well for most tasks. Subscribers could change it anytime with `/model`.

For the occasional hard problem, the same release brought back the "ultrathink" keyword, which enables high effort for the next turn. Priya kept medium effort for everyday work and wrote "ultrathink" when she reached the concurrency bug.